A 3D-printing forum's assistant uses retrieval-augmented generation (RAG): a search step fetches pieces of stored text, called RAG chunks, and passes them to Claude with the question. Some chunks are long troubleshooting write-ups. Others are slicer-setting entries that only make sense whole. The developer wants source references suited to each.

With the Claude API's citations feature, the document type chosen for a RAG chunk decides how finely it can be cited. Putting each write-up into its own plain text document lets the API chunk it into sentences, so Claude can cite the specific sentences about nozzle clogs. Putting the setting entries into one or more custom content documents prevents further chunking, since the API uses those blocks as supplied. Custom content also suits developers who want to customize any additional chunking. All documents in the request need `citations.enabled=true`.